Timing for a flashcard-writing tool on the Claude API wobbles from run to run, and one tweak looks slightly faster on Monday and level on Tuesday. Its developer is unsure whether to bin it.

Noise is the dividing line in a measured latency search, which weighs many speed changes on an eval. A change whose quality lands within the noise of the bar, or whose seconds land within the noise, is marked "can't tell". It stays in play only where the point estimate is favorable, and then it is tried again in the combinations. "Dropped" needs clearer evidence: the change fails the quality bar or the limit on the second wait (the one not being optimized) by more than the noise, or it made what it targets measurably worse. The wobbly tweak is therefore "can't tell", and it survives if its estimate points toward faster.